**How does Claude learn what arguments my Rust function takes?**

*First time adding tools. I gather Claude needs a description of the inputs, but I don't know what form it takes.*

A tool's input is described by a JSON schema, and the Anthropic Rust SDK (in beta) spares you from writing it by hand. Declare the input as a Rust type with two derives:

```rust
// cargo add anthropic schemars serde --features anthropic/schemars,serde/derive
#[derive(serde::Deserialize, schemars::JsonSchema)]
struct GetWeather {
    /// The city to look up
    city: String,
}
```

The `schemars` crate produces the schema from two things: the type itself and its doc comments, so `/// The city to look up` contributes as well. The type also works in the return direction. When Claude calls the tool, `parse_input()` gives you that call's input as a `GetWeather`:

```rust
let GetWeather { city } = call.parse_input()?;
```